Customers of a no-code builder for wedding websites type a change request and watch until the edit lands. Its developer plans to have the coding model check in with a stronger one and has budgeted the money but not the wait.

This is an advisor pairing: an executor model performs the task and consults an advisor model. Each consultation sits on the task's critical path, meaning that it adds to the time before the task finishes. The latency cost is about one or two extra frontier-model calls per task.

Anthropic's internal agentic-coding benchmark gives the counts. The August 2026 pairing, Claude Opus 5 with a pre-release Claude Fable 5.1 advisor, averaged about two consultations per attempt. The September 2026 pairing, Claude Opus 5.5 with the released Claude Fable 5.1, requested 1.39 and received 1.35. The developer should time tasks end to end with the advisor on.